On a hospital construction project, the general contractor's assistant must answer questions that cut across specifications, change orders and months of site reports. The developer slices this material into small pieces, worried that the model will forget its instructions once the input gets large, and is hunting for a setting that unlocks more room.

With Claude Opus 5 there is no larger size to unlock. Its context window, the amount of material the model can work with at once, is 1M tokens, and that figure is both the default and the maximum. Instruction following, tool calling and reasoning stay consistent throughout the window.

If the project files fit within 1M tokens along with the prompt and conversation, they can be supplied together. An archive beyond that size still has to be narrowed down, because 1M tokens is the ceiling.